`claude mcp get <name>` is the Claude Code command for verifying that OAuth credentials are configured for a Model Context Protocol (MCP) server. Replace `<name>` with the name you gave the server when adding it. For a server added as `my-server` with flags such as `--client-id` and `--client-secret`, run:

```bash
claude mcp get my-server
```